**Where the bootstrap server keeps everything it can hand out**

The Claude in Office `/bootstrap` endpoint returns per-employee `skills` and `mcp_servers`, so the server needs a complete list of the options available to give. In Anthropic's Python reference implementation (anthropics/financial-services repository), that full catalog is defined in `config.py`. To change which skills can be distributed you edit `SKILLS`, and to change which MCP servers can be distributed you edit `MCP_SERVERS`.